**Summarize an MCP resource without uploading it first?**

*I want Claude to summarize a text file that my MCP server exposes by URI. I assumed a file upload was mandatory. TypeScript.*

You can send it inline. Read the resource with your Model Context Protocol (MCP) client, convert it with `mcpResourceToContent()` from the Anthropic TypeScript SDK's beta module `@anthropic-ai/sdk/helpers/beta/mcp`, and place the result beside your instruction in the `content` array:

```typescript
const resource = await mcpClient.readResource({ uri: "file:///path/to/doc.txt" });
await anthropic.beta.messages.create({
  model: "claude-opus-5-6",
  max_tokens: 1024,
  messages: [
    {
      role: "user",
      content: [
        mcpResourceToContent(resource),
        { type: "text", text: "Summarize this document" }
      ]
    }
  ]
});
```

One limit applies: `mcpResourceToContent()` throws `UnsupportedMCPValueError` for values that the Claude API doesn't support, such as an unsupported MIME type.